Escalations fell by over 50%, cases solved per hour improved by more than 30%, and customer satisfaction rose 20% even as support spend went down. Anthropic's guide "Building effective AI agents" reports these results under the label "AI-enhanced human support coordination," for an approach that aims at resolving complex Tier 2+ issues instead of only deflecting simple queries. The company is Assembled, and the Claude-powered platform is called Assist.